Hana, a graduate student who writes analysis scripts, is drafting her first Claude Code command. She wants its instructions to refer to what has changed in her project at that moment, and she is looking for an example of how such information is written into a command file.

The commit-push-pr command in the anthropics/claude-code repository shows one. Its "Context" section gives the repository's current state through three shell commands, each written as an exclamation mark followed by the command in backticks:

```
- Current git status: !`git status`
- Current git diff (staged and unstaged changes): !`git diff HEAD`
- Current branch: !`git branch --show-current`
```

The first covers the git status, the second covers both staged and unstaged changes, and the third gives the current branch. The task written below them begins "Based on the above changes:", so Claude's steps build on this context.